**Q: How do I tell Claude Desktop's built-in browser which sites get our client certificate?**

List them in `builtinBrowserClientCertificateHosts`. Claude Desktop v5.11492.0, released 2026-11-12, added this key to the settings for third-party (3P) deployments, those that use the organization's own model provider. It names the sites that receive a client certificate in the built-in browser and in preview panes. If your devices sit behind a proxy that asks for a certificate on every site, use `*`.

Only machine-wide device management can set the key. Timing matters in two cases: on Linux, or when it would be the only key in a Windows policy, add it after the devices have updated.